`client.messages.create` in the Anthropic Python SDK accepts a PDF by URL when the user message contains a `document` block whose `source` has `"type": "url"` and a `url` value. A `text` block after it holds the question. This example uses `claude-opus-5-6`:

```python
client = anthropic.Anthropic()
message = client.messages.create(
    model="claude-opus-5-6",
    max_tokens=1024,
    messages=[
        {
            "role": "user",
            "content": [
                {
                    "type": "document",
                    "source": {
                        "type": "url",
                        "url": "https://example.com/annual-report.pdf",
                    },
                },
                {"type": "text", "text": "What are the key findings in this document?"},
            ],
        }
    ],
)

print(message.content)
```

The call works only on platforms that accept URL sources.